If an interface uses a live summary of Claude's reasoning as its sign of activity, that sign is absent during the reasoning phase on Claude Opus 5.6 and Claude Sonnet 5.6. Both models deliver the text only once they have finished reasoning, so the app needs a separate progress indicator to cover the wait. The content affected by this timing is the thinking summary.